**Claude Managed Agents cloud sandbox: which OS, and whose machines?**

Linux, on infrastructure that Anthropic manages. A cloud sandbox is an isolated Linux container, and it is the place where a Claude Managed Agents session's tools and code run. When the agent runs a shell command or executes a script that it wrote, the work happens inside that container and not on your laptop or servers.

Teams that want tool calls to run on their own infrastructure have a different feature, self-hosted sandboxes, in which Claude still runs on Anthropic's side.